For a model railway club, a volunteer is scripting a layout advisor in Python. He wants the terminal to show a digest of Claude's reasoning and then the advice, each under its own label.

The Anthropic Python SDK returns both as content blocks when adaptive thinking runs with `display` set to `"summarized"`. On Claude Opus 5.6 (`claude-opus-5-6`), `display` defaults to `"omitted"`, so the script sets it:

```python
import anthropic

client = anthropic.Anthropic()

response = client.messages.create(
    model="claude-opus-5-6",
    max_tokens=16000,
    thinking={"type": "adaptive", "display": "summarized"},
    messages=[
        {
            "role": "user",
            "content": "Design a two-loop track plan with a siding for a 2 m by 1 m table.",
        }
    ],
)

for block in response.content:
    match block.type:
        case "thinking":
            print(f"\nReasoning digest: {block.thinking}")
        case "text":
            print(f"\nAdvice: {block.text}")
```

The `match` on `block.type` avoids fixed positions. A `thinking` block can come before the `text` block, or be missing when Claude skips thinking, so index 0 could hold either kind.